# Review: a settings card for a Claude Code cloud environment

When Claude proposes settings for a Claude Code cloud environment, the configuration that cloud sessions run in, the proposal appears on a card. Accepting the card saves its settings to the environment, so the review comes first. Suppose the proposed environment variables are these:

```text
NODE_ENV=development
BUILD_LABEL=release #42
CLAUDE_AUTOCOMPACT_PCT_OVERRIDE=<value>
PARTNER_API_TOKEN=<token>
```

**Line 1 is fine.** The format is `.env`, one `KEY=value` pair per line, and a plain value needs no quotes.

**Line 2 loses data.** In an unquoted value, `#` starts a comment and the remainder of the line is dropped. The fix is a matching pair of quotes, which don't become part of the value:

```text
BUILD_LABEL="release #42"
```

A value that spans multiple lines needs quotes as well.

**Line 3 does nothing.** A cloud session sets `CLAUDE_AUTOCOMPACT_PCT_OVERRIDE` itself at startup, and that value overrides one added to the environment.

**Line 4 is grounds to decline.** A card should be declined when it contains a key, token, or password that you don't want Claude's commands to read. When Claude asks for a key, the right place for it is the form that Claude shows at claude.ai/code. That form saves it as a network secret, a key stored outside the session's VM and added to requests by Anthropic's agent proxy. The key should not be pasted into a message.

**One more check.** If the card includes a setup script, read it before accepting, because the script runs as root.